The strict tool limit on Claude Opus 5.6 is 256 per request, up from 20 on Claude 5.5 and earlier models. A strict tool is one declared with `strict: true`. The limits on optional parameters and union-type parameters don't apply to Claude Opus 5.6 either. These are complexity limits only. The remaining JSON Schema limitations for structured outputs and strict tool use are still in force, for example the rule that every object sets `additionalProperties: false`.